**Briefing: the Padlet connector for Claude, for school and team library admins**

*Scope.* Padlet hosts collaborative boards called padlets, and its connector for Claude includes a set of capabilities for admins of school and team libraries. Those admins can manage membership and invitations, per-role permissions, single sign-on (SSO) configuration covering OAuth providers and SAML, approved email domains, content safety, and allowed attachment types.

*Tools.* The listed library tools include these:

- For membership and invitations, there are `bulk_invite_library_members` and `get_library_invite_links`.
- For SSO, there are `create_library_saml_connection` and `get_library_oauth_settings`.
- For approved email domains, there is `add_library_approved_domain`.
- For content rules, there are `get_library_content_safety` and `get_library_attachment_type_settings`.

*Authority.* According to its Claude marketplace listing, the connector respects Padlet's permission model and runs every action against the authenticated user's Padlet account. What it can see and change matches what the signed-in person could see and change in Padlet itself, and nothing more.

*Irreversible steps.* The listing describes a small number of operations that cannot be undone. Removing approved domains, invitations, or collaborators is irreversible, and so is deleting comments, automations, or custom fields. These operations are annotated as destructive so that the assistant confirms with the user before proceeding. Deleting a post or a section works differently: it is a soft-delete, and a dedicated restore tool can bring the item back.